# Interpreting `keptData` and `failureCode` after `claude plugin uninstall --json`

A script that removes Claude Code plugins with `claude plugin uninstall --json` gets one JSON object on the last line of stdout. Two of its fields are easy to misread. "Data directory" below means `~/.claude/plugins/data/<id>/`.

| Situation | What the result shows | What remains |
| :- | :- | :- |
| Only installation removed, directory deleted | `keptData: false` | No data directory |
| Plugin still installed at another scope or in another project | `keptData: false` | Options, secrets and data directory |
| Only installation removed with `--keep-data` | `keptData: true` | Data directory |
| Settings check not confirmed | `failureCode: "settings_still_on"` | The plugin and everything it saved |

The first two rows share a value. `keptData: false` is reported when the directory is deleted and equally when another installation is the only reason it stays, so it isn't proof that the folder is gone.

`keptData: true` marks data that outlived what would be the final uninstall. Besides an explicit choice to keep it, this happens when another installed plugin uses the same folder, or when Claude Code can't read back its list of installed plugins. The counterpart in the `/plugin` panel is the text `· data preserved`, shown if `/plugin` asked about the data. For cases in which the user didn't choose to keep the data, both indicators require Claude Code v2.1.281 or later.

The last row is a failure. Claude Code couldn't confirm that the scope's settings no longer switch the plugin on, so the plugin stays installed. In human-readable output, the failure line continues with text such as `"formatter" was not uninstalled:` and names a settings file. This check requires Claude Code v2.1.282 or later.